The BoldTrail plugin for Claude, which connects Claude to a user's BoldTrail account, lists its tools by name in the Claude marketplace. Its contact and communication tools include `getContacts`, `getFullContactDetailsById`, `getContactActivityStream`, `createContact`, `addNoteToContact`, `sendEmailToContact`, `bridgeCallToContact`, `listCampaigns` and `assignCampaignToContact`. The plugin only recognizes contacts associated with the signed-in user's BoldTrail account and role.